**`ToolResultBlock` and agent IDs (Python Claude Agent SDK)**

`ToolResultBlock` is the content block in which the Agent tool's result, including the `agentId: <id>` text of a completed subagent, reaches Python code. Its `content` attribute may or may not be a list, so wrap a non-list value as `[{"text": block.content}]` first. Then search each text part with the regular expression `agentId:\s*([\w-]+)`.

```python
import re
from claude_agent_sdk import ToolResultBlock


def extract_agent_id(block: ToolResultBlock) -> str | None:
    parts = block.content if isinstance(block.content, list) else [{"text": block.content}]
    for part in parts:
        if match := re.search(r"agentId:\s*([\w-]+)", part.get("text") or ""):
            return match.group(1)
    return None
```